**Sending malformed input back without breaking the reply**

Bad tool input often contains stray quotes, and pasting it into a string by concatenation leaves them unescaped. A JSON library handles the escaping. This matters when validation fails on an `eager_input_streaming` tool and the `tool_use` block is still available, as with raw SSE or a manual Claude API loop after Python's `get_final_message()` or TypeScript's `finalMessage()`. Skip the tool and answer with an error result that Claude can retry from, wrapping the raw text in `INVALID_JSON`.

```python
result = {
    "type": "tool_result",
    "tool_use_id": "toolu_01...",
    "is_error": True,
    "content": json.dumps({"INVALID_JSON": raw_input}),
}
```